**I've built a few telephony integrations. For Zoom Phone, I assume I key the stored events by call ID and match them against the call records once the call is over. Correct?**

Yes, that is the Persist stage as the phone skill of the partner-built Zoom plugin (in Anthropic's knowledge-work-plugins repository) describes it. The app saves event snapshots keyed by `callId`. After the call completes, it reconciles those snapshots to call history or call element records. Persist is the fifth stage of the skill's Zoom Phone lifecycle. It comes after Engage, where events such as `zp-call-*` arrive, and before Post-call, where notes or a disposition are saved.